**Choosing between declaring and defining a tool**

Ask whether the tool is known when the first Claude Messages API request goes out. If it is, it belongs in the `tools` array. If it is unknown then, or its definition changes afterward, send it by value as a `tool_definition` in a mid-conversation system message, which requires the `inline-tools-2026-09-15` beta header and a supported model such as `claude-sonnet-5-6`. Wanting to hold a known tool back isn't a reason to define it inline. Declare it with `defer_loading: true`, and name it in a `tool_addition` reference once it should become available.